Weather-model runs for a crop-planning service are kicked off by agents through async tools, a feature the team adopted on self-hosted Claude Managed Agents 0.20.0. The team now needs to redeploy the release it ran before, and someone suggests simply leaving the open sessions in place and picking them up afterward.

Those sessions shouldn't be carried across. A session that uses async tools can have its turns fail on the old release. The preparation has two parts, both done while 0.20.0 is still running: let each such session finish, and then archive it.

For the crop-planning team, this means identifying every session that uses async tools, waiting for each to complete, and archiving them one by one. After that, the redeploy, which puts the old release back on the migrated database, can go ahead.